# Troubleshooting: "Invalid `signature` in `thinking` block" on Claude Sonnet 5.5

**Symptom.** A follow-up Claude API request that replays an assistant turn fails with a 400 `invalid_request_error`. Two causes share the same opening words, and the rest of the message tells them apart.

**Cause 1: the block itself was altered.** A thinking block carries a cryptographic signature and has to go back byte-for-byte. In a Claude Cookbook test on Claude Sonnet 5.5, replacing only the signature's last four characters produced a message that ends right there:

```
messages.1.content.0: Invalid `signature` in `thinking` block
```

Send the block exactly as it was received.

**Cause 2: something earlier in the conversation changed.** On Claude Sonnet 5.5 a thinking block is bound to its prefix: the system prompt, the tools array and all earlier messages. When `thinking.block_binding.prefix_mismatch_behavior` is `"error"`, an intact block is refused after even a tiny edit, such as adding " Thanks!" to the user's question. Accounts created on or after August 31, 2026 get this 400 by default, and older accounts opt in through a beta header. The message continues with "The block is bound to a different conversation", points at the first differing location (for example `messages.0.content.0`), and proposes either removing the block or switching `prefix_mismatch_behavior` to `"drop_block"`.

**Catching both in Python.** Each error surfaces as `anthropic.BadRequestError`. The binding setting goes through the beta endpoint, where `tools` and `messages` are your tool definitions and history:

```python
import anthropic

client = anthropic.Anthropic()
try:
    result = client.beta.messages.create(
        model="claude-sonnet-5-5",
        max_tokens=16000,
        thinking={
            "type": "adaptive",
            "display": "summarized",
            "block_binding": {"prefix_mismatch_behavior": "error"},
        },
        output_config={"effort": "xhigh"},
        tools=tools,
        betas=["thinking-binding-controls-2026-08-01"],
        messages=messages,
    )
except anthropic.BadRequestError as e:
    print(e)
```